**`~/.claude/plans`**

`~/.claude/plans` is Claude's internal plan directory, according to the Claude Cookbook chief of staff notebook (September 2025). That notebook runs a Python Claude Agent SDK agent in plan mode, `permission_mode="plan"`, where the agent drafts a plan but executes nothing. It treats the directory as one place a plan might be stored and searches it for Markdown files matching `*.md`.

```python
import glob as glob_module
import os

claude_plans_dir = os.path.expanduser("~/.claude/plans")
glob_module.glob(os.path.join(claude_plans_dir, "*.md"))
```